A chess club's Java service has Claude annotate tournament games using a move-database tool. When an annotation runs out of room, the developer wants it dropped from the conversation and the request sent again with new settings.

The Java SDK's tool runner for the Claude API (beta), which normally appends tool-call turns itself, supports this through two methods. `runner.params()` returns the current parameters, and `runner.setNextParams()` replaces them for the next iteration:

```java
runner.setNextParams(runner.params().toBuilder()
    .maxTokens(2048)
    .build());
```

Made inside the loop, this call marks the turn as user-managed. The message that was just yielded is discarded instead of appended, and the next request carries exactly the parameters supplied. The discard happens on any turn where the call runs, so put it behind a condition. Also set `.maxIterations()` when building the runner so that repeated resends stay bounded.